**`allowed_callers` on beta tool definitions**

`allowed_callers` is an optional array on tool definitions in the Claude API's beta Messages API, including the bash tool `bash_20241022` and the web fetch tool `web_fetch_20250910`. It accepts four string values: `"direct"`, `"code_execution_20250825"`, `"code_execution_20260120"` and `"code_execution_20260521"`. Since the field is an array, a definition can list more than one of them:

```json
{"type": "bash_20241022", "name": "bash", "allowed_callers": ["direct", "code_execution_20260521"]}
```